**Q: New to this. Which documents spell out how Anthropic may use data from the Claude calls I make through Microsoft Foundry?**

Start with two documents, which hold Anthropic's data use terms:

- Commercial Terms of Service: https://www.anthropic.com/legal/commercial-terms
- Data Processing Addendum: https://www.anthropic.com/legal/data-processing-addendum

There is one exception. If your organization negotiated an agreement with Anthropic that covers Foundry, read that agreement instead of these two.

Anthropic's terms aren't the whole picture, because Microsoft's terms also apply to your use of Microsoft Foundry. All of this is true under both hosting options for Claude on Foundry, Hosted on Azure and Hosted on Anthropic.